To upload historical queue metrics to Zoom Workforce Management, a client sends this request, whose operation ID is `Uploadhistoricalqueuemetrics`:

```
POST /workforce-management/imports/historical-queue-metrics
```

Reading the metadata of such an import uses a path with the import's ID placed after `imports`:

```
GET /workforce-management/imports/{importId}/historical-queue-metrics
```

The Zoom plugin's Workforce Management reference, in Anthropic's `knowledge-work-plugins` repository, gives that second operation's ID as `Viewhistoricalqueuemetricimoprtmeta`, with exactly that spelling. Both calls sit under the Imports tag of the Zoom Workforce Management API.